An administrator who reads version numbers from Claude Code's OpenTelemetry export can see two kinds of value in the same field. For local sessions run from the Code tab of the Claude Desktop app, the default value is the Desktop app's version. Otherwise the value is the version of Claude Code itself. The field that carries both is the `service.version` resource attribute, which accompanies metrics and events.